A corporate development manager proofreads an advisory presentation and sees that an executive's title is wrong on the team slide. It looks like a small slip, and she asks whether it can stay until the next revision.

Under the severity classification of the ib-check-deck skill, it cannot. The skill belongs to the Pitch Agent plugin in Anthropic's anthropics/financial-services repository, and it ranks this kind of error as Critical, the level that must be fixed before client delivery. Four kinds of issue are Critical:

- Number mismatches across slides
- Calculation errors
- Factual inaccuracies (names, titles, dates)
- Data contradicting narrative

A wrong title is a factual inaccuracy, so it ranks alongside a miscalculated total or a claim that the deck's own data contradicts. A wrong date is also Critical, whereas a mere variation in date format is classed as Minor.